The Benevity connector can be used in Claude for pre-donation research, meaning learning about a nonprofit before giving to it. A user on a paid Claude plan might ask, "Tell me about the mission and programs of [organization name]", filling in the charity's name. The connector handles research only, so the donation itself is made on the nonprofit's website.